Forced tool choice in the Claude API has two forms: `tool_choice: {type: "any"}` requires some tool call, and `tool_choice: {type: "tool", name: ...}` requires a call to a named tool. Both forms are rejected by Claude Fable 5.2, Claude Fable 5.1, Claude Mythos 5.2, Claude Mythos 5.1, Claude Opus 5.6, Claude Opus 5.5, Claude Sonnet 5.6 and Claude Sonnet 5.5. The rejection is a 400, and it comes back from `count_tokens` and Batches too:

```
tool_choice: type "tool" and "any" are not supported for this model.
```